**Our inspector just wrote "hole too big" on the reject tag. Good enough for the nonconformance report?**

Not by the standard of the ncr-writeup skill in Anthropic's Claude for Manufacturing plugin. The skill teaches that a nonconformance report (NCR) should state the observed condition as a measurement where possible. Its own illustrative example is nearly your case: write "Hole diameter 0.512 in" and not "hole too big." The figure 0.512 in is only the skill's example, so your report would carry whatever value was recorded for your part. The qualifier "where possible" matters too. The skill's first step accepts either a measured or an observed condition, and when a measurement exists it is taken as recorded, together with the gage that produced it.